**Question:** I built a plugin for Claude and want people to find it inside the app. Do I have to become an Anthropic partner before I can get listed anywhere?

**Answer:** No, there's no partner program to apply to first. The place to be listed is Anthropic's directory at claude.ai/directory, the catalog of plugins and connectors that people browse inside Claude. Anyone on a paid Claude plan can submit to it. On Team and Enterprise plans your role matters too, so you may need an Owner to submit. Submitting doesn't publish your plugin instantly, because Anthropic checks each submission before it's listed. When your plugin, or the MCP server behind it, is ready, open the developer portal at claude.ai/directory/manage.